`build-report-lite.mjs`, the lite eval report builder of the claude-api skill, produces a report that needs only a short verification. Check the variant count and case count in the header, then confirm that every per-variant column shows numbers. A blank column has two possible causes: the runner's `grade` output is not a `{metric_id: number}` dict, or every rep (repeated run of a case) had a non-ok `status`.